**Porting a cleanup script between clouds**

A consultant named Ingrid serves two clients, one on Amazon's cloud and one on Google's. She is adapting a script that removes stored secrets, and she cannot find where the workspace goes in the second version.

Anthropic's example requests for the beta Delete a Credential endpoint place it differently on each platform. On Claude Platform on AWS, the workspace is named in a header:

```bash
-H "anthropic-workspace-id: $ANTHROPIC_AWS_WORKSPACE_ID"
```

On Google Cloud (Anthropic managed), the project and workspace ID are part of the URL path, ahead of the vault route:

```
/v1/projects/{project}/locations/global/workspaces/{workspace}/invoke/v1/vaults/{vault_id}/credentials/{credential_id}
```

Ingrid keeps the `DELETE` method and the `anthropic-beta: managed-agents-2026-04-01` header in both versions. For the Google Cloud client she moves the workspace ID into the path and adds the project before it.